# `"type": "adaptive"` matches the default

`"type": "adaptive"` is the `thinking` type sent with `"drop_block"`, the beta setting that has the Claude API drop invalid thinking blocks:

```json
{"thinking": {"type": "adaptive", "block_binding": {"prefix_mismatch_behavior": "drop_block"}}}
```

For requests that never set `thinking`, adding this object changes nothing else. Models with preserved thinking, such as `claude-opus-5-6`, `claude-sonnet-5-6` and `claude-haiku-5-5`, already think adaptively by default. The request also needs the header `anthropic-beta: thinking-binding-controls-2026-08-01`. Requests that turn thinking off are a separate case, and their thinking should be removed by hand.